**Automatic retries stop where the stream begins**

By default the Claude API SDK retries a failed request up to two times, but it makes no retry for an error that arises within a stream. When you stream over server-sent events (SSE), the 200 status can go out first and the failure can follow, outside the usual status-code mechanisms. Write handling around the code that consumes the stream so that it catches the mid-stream error event.